**An MCP server stops connecting after updating to Claude Code 2.1.287**

If an MCP server connected before the October 1, 2026 update to Claude Code 2.1.287 and fails afterward, put this line in the server's MCP config entry:

```json
"bareElicitationCapability": true
```

The fix accompanied a feature of that release, which let MCP servers on the 2025-11-25 protocol prompt the user with a URL, such as for signing in. These are called URL prompts, and the config key to remember is `bareElicitationCapability`.